A publisher's nightly job writes book summaries without streaming. One record shows output tokens from the requested model, although none of that model's words appear in the saved summary, and the developer suspects a bug.

This is how server-side fallback behaves. The Claude API beta (header `server-side-fallback-2026-07-01`) passes a refused request to another model. In a non-streaming response, `content` opens with the `fallback` blocks, which mark the handovers, and the fallback model's content follows them.

If the first model refuses after writing part of an answer, that partial output is omitted from the response, and the fallback model begins without it. The omitted output still appears in `usage.iterations`, the list of attempts, and it is billed. The job can save the content after the `fallback` blocks as the summary, and its cost records should include the first model's tokens.